**Who wrote the Claude Tag agent identity article?**

Noah Zweben, a member of technical staff on the Claude Code team, wrote "Agent identity in Claude Tag: a new access model for autonomous, team-wide AI." The piece appears among the articles on claude.com. It explains how Claude Tag's agent identity access model works, in which Claude uses its own accounts set up by an admin and tied to the workspace. Zweben's article also covers how the model moves permissions from per-user to per-channel and gives best practices for configuring it in a team's workspace.